A freelance developer named Tomás has installed the Engineering plugin from Anthropic's knowledge-work-plugins repository. A client wants a booking platform for yoga studios, and Tomás wonders how to phrase his request so that Claude treats it as architecture work.

The plugin's system-design skill lists its trigger phrases in its description: "design a system for", "how should we architect", "system design for" and "what's the right architecture for". Tomás could therefore write, "Design a system for booking classes across several studios."

Those exact words are not the only way in. The description also names three needs that trigger the skill: help with API design, help with data modeling, and help with service boundaries. If Tomás later asks where the payments service should end and the scheduling service begin, that question concerns service boundaries and falls within the system-design skill.